**`S256` code challenge method**

`S256` is the PKCE code challenge method that Model Context Protocol (MCP) clients MUST use when they are technically capable of it. PKCE is the mechanism in which a client creates a secret verifier-challenge pair to protect an authorization code. The rule appears in the 2026-07-28 MCP authorization specification, which attributes the requirement to OAuth 2.1 Section 4.1.1. Technical capability is the one condition attached to it.